A mid-conversation system message is the append-only way to change Claude's instructions partway through a conversation on the Claude API. It is added to the conversation and leaves what was already sent intact. Use it in place of rewriting the `system` field, because editing content that has already been sent can restart the prompt cache.